The Test stage in Anthropic's article "The path to an AI-native SDLC" addresses defects that are found late. At the Walk level, the team's `CLAUDE.md` tells Claude to run the build, tests and lint before saying the work is done; engineers step in if Claude gets stuck or needs a decision. At the Run level, Claude also uses verification loops before a PR opens, with skills like `/code-review` to find bugs and `/verify` to check that the change works in the app. Evals on real tasks show whether changes to Claude's setup make its work better or worse.